The role removal test checks the roles in a Keycloak realm that accepts workload authorization grants from a self-hosted Claude Managed Agents deployment. It uses the test agent, whose Keycloak user starts with the role of every scope. For each role, take only that role away from the user and have the agent call a tool that needs it. The session's deployment log must then have `did not accept`. Run the test again after any change to roles.